**Does the Claude Cowork product guide cover practical setup, or only ideas for what to use it for?**

It covers both. On the practical side, Anthropic's Claude Cowork product guide, published June 5, 2026, goes through setup and system requirements, the permissions model, and what to try first. On the usage side, it presents seven common workflows for Claude Cowork, the company's knowledge work agent that runs in the Claude desktop app. Anthropic's announcement of the guide names three of those seven workflows: research briefs, meeting prep and recurring reports. A new user therefore gets installation and permissions information along with a set of typical jobs to delegate.